A setup routine in Rust that needs a cloud environment named "my-dev-env" for Claude Managed Agents (beta) assembles the request from the inside out. Network settings go into a cloud configuration, and the cloud configuration goes into the request along with the name. The types for those layers are `BetaLimitedNetworkParams`, `BetaCloudConfigParams` and `EnvironmentCreateParams`, all from `anthropic::types::beta::environments`.

```rust
let network = BetaLimitedNetworkParams::new();
let cloud = BetaCloudConfigParams::new().networking(network);
let params = EnvironmentCreateParams::new("my-dev-env").config(cloud);
let environment_id = client.beta().environments().create(params).await?.id;
```

Keep `environment_id` for reuse. Version-controlled files synced with the `ant apply` CLI command are the recommended alternative to this code.